**Why compaction can cost more in Claude Code 2.1.326**

Higher compaction costs are possible in Claude Code, Anthropic's agentic coding tool, after release 2.1.326. The cause is a change of model: whichever model is answering the user also performs the compaction, for instance Opus with `opusplan`. The change applies specifically to automatic compaction that happens while the user is in plan mode.